**I ported my agent from the Python Claude Agent SDK to TypeScript and kept `env` with just my two custom variables. I assumed the rest would be inherited as before. Is that wrong?**

It is, because the two languages treat `env` differently. In the Python Claude Agent SDK, `env` is merged on top of the inherited environment. In TypeScript, `env` replaces the environment of the `claude` subprocess, so inherited variables such as `PATH` and `ANTHROPIC_API_KEY` are lost unless you carry them over. Spread `...process.env` first and add your variables after it:

```typescript
options: {
  env: {
    ...process.env,
    CLAUDE_CONFIG_DIR: configDir,
    CLAUDE_CODE_DISABLE_AUTO_MEMORY: "1",
  },
}
```